`organization_binding_mismatch` is a `reason` value that appears in the `input_transformations` field of a response. It marks a Claude Fable 5.2 or Claude Mythos 5.2 thinking block that the API dropped because the sending account neither produced it nor is linked to the account that did. Every dropped block is listed. The report is available on the Claude API and on Claude Models on Google Cloud (Google managed), and the request needs the `thinking-binding-controls-2026-08-01` beta header.